**Pausing an agent always halts whatever its sandbox is doing, right? Why would anyone stop one manually on self-hosted Claude Managed Agents?**

A pause doesn't always stop the sandbox. Compromised code can freeze the sandbox's worker and carry on running, and it keeps the sandbox's network access while it does. On a self-hosted Claude Managed Agents server, two situations call for stopping the sandbox yourself: you suspect that it's compromised, or its session still reports `pausing` after a minute. Either one is enough, so a suspicion of compromise doesn't have to wait for a stuck status. To do the job, you need an administrator's credential and a terminal, prepared the same way as for pausing an agent.